**Q: Okay, so the authorization server fetched my MCP client's metadata JSON and it passed validation. Do I get issued a new client ID now, or what happens next?**

You keep using the same URL. In SEP-991, the Model Context Protocol (MCP) proposal created 2025-07-07, once a Client ID Metadata Document (the JSON at your HTTPS client ID URL) validates, the authorization server shows the user a consent page with your `client_name`. If the user approves, the server sends an authorization code via the `redirect_uri`. Your client exchanges that code for an access token, again passing the URL, for example `client_id=https://app.example.com/oauth/metadata.json`. It then sends MCP requests to the MCP server with that access token. SEP-991 is a Final, historical record, and the current MCP specification gives the authoritative requirements.